**Q: Walk me through the before and after. What changes in the conversation when a five-step tool chain moves to programmatic tool calling?**

Before, the Claude API conversation goes through five roundtrips. Each one pairs a `tool_use` block, in which Claude requests a call, with a `tool_result` block, which returns the output. Those five results accumulate in the history and consume context.

After, Claude emits one script that calls all five functions from within Anthropic's code execution sandbox. The five separate exchanges collapse into that single code block.

For context management, the key difference concerns the intermediate results, the outputs produced along the way as the script runs. With programmatic tool calling they never enter the conversation history, so they don't build up there.